**`requires_action`, `budget_reached` and `retries_exhausted` idles with workflow runs**

These three values are stop reasons on `session.status_idle` in Claude Managed Agents (beta). In a session with dynamic workflow runs, none of them says whether the agent has read a run's ending notice, the off-stream message the server sends it after `workflow_run.status_ended`. For that reason none of them signals that the work is done. The idle that does is one with `end_turn` while no run is open.